Whether there is a sandbox on your server or cluster depends on how you connect it to Claude Science in Claude. Code is sandboxed by default with remote control, the recommended method. Shell commands have no sandbox when you connect over SSH from the Claude desktop app, using the key you already have. You need one of these methods for every SSH host you had in the old Claude Science desktop app, since each must be reconnected.